**Deny or mask: comparing credential modes in Anthropic Sandbox Runtime**

Anthropic Sandbox Runtime (srt) has a `credentials` option for secrets whose real values a sandboxed command must not read. It covers environment variables, listed under `credentials.envVars`, and files, listed under `credentials.files`. Each entry uses one of two modes.

| | `mode: "deny"` | `mode: "mask"` |
|---|---|---|
| Inside the sandbox | The value is withheld. | A sentinel stands in place of the value. |
| On egress | No substitution is described. | The proxy substitutes the real value back for hosts in the entry's `injectHosts`. |
| Extra requirement | None is stated. | `network.tlsTerminate`, unless opted out. |

When a masked entry gives no `injectHosts`, the list defaults to `network.allowedDomains`, the set of domains that the sandbox permits.

Masking depends on `network.tlsTerminate` so that the real value only leaves over a verified TLS connection. Setting `credentials.allowPlaintextInject` opts out of that requirement. Platform matters for files: they are masked on Linux only, and macOS denies a masked file instead.

A different option also works through the command's environment, but it adds configuration instead of hiding values. `git.safeDirectories` lists directories that git should treat as `safe.directory` inside the sandbox, for cases where the working tree is owned by another user. One example is the repository top level when the command runs from a subdirectory. srt injects the list through `GIT_CONFIG_*` environment variables, and the option grants no write access of its own.